Daniel, a backend developer, has been studying AI behaviour one topic at a time during his commute. He has finished the Next Token Prediction, Knowledge, Working Memory and Steerability sections of the Claude Academy course "AI Capabilities and Limitations". His notes sit on four separate pages, and he wonders whether anything is left that brings the topics together.

The course's final lesson section is the one he needs. It is called "Putting it all together and next steps", and it contains two lessons: "When Properties Collide" and "Next Steps". They are the last of the course's 13 lessons.

From "Try It Out: Steerability", Daniel follows the "Next lesson" link, which leads to "When Properties Collide". He then takes "Next Steps". Once that lesson is done, what remains in the course outline is the Course Quiz and the completion badge.